Two people share the work when an MCP tunnel token leaks in Claude Enterprise. The engineer running the tunnel stack handles every step not assigned to an Owner. The first move, though, comes from a person with the Owner or Primary Owner role, who acts right away on the tunnel's own page to cut off access. That page is reached in claude.ai through Organization settings > Tunnels (claude.ai/admin-settings/tunnels).